**JSON and Markdown responses compared, with pagination**

Every MCP tool that returns data should support two response formats, according to the best practices reference in the mcp-builder skill of Anthropic's anthropics/skills repository on GitHub. The formats serve different readers.

| | JSON | Markdown |
|---|---|---|
| Setting | `response_format="json"` | `response_format="markdown"` |
| Purpose | Programmatic processing | Human readability |
| Content | Machine-readable structured data | Formatted text with headers and lists |
| Metadata | All available fields and metadata included | Verbose metadata omitted |

JSON output should keep its field names and types consistent. Markdown, which is typically the default, does extra presentation work: timestamps are converted to a human-readable format, and display names are shown with their IDs in parentheses.

Tools that list resources face the further question of how much to return at once. Pagination means delivering results in portions, and the reference asks that it be implemented with either an `offset` or a cursor. The `limit` parameter must always be respected, and a reasonable default applies, with 20-50 items being typical. A tool should never load all results into memory, a rule that matters most for large datasets. The response should carry pagination metadata, namely `has_more`, `next_offset` or `next_cursor`, and `total_count`.

The reference gives this example of a paginated response:

```json
{
  "total": 150,
  "count": 20,
  "offset": 0,
  "items": [...],
  "has_more": true,
  "next_offset": 20
}
```

Here 20 of 150 items are returned from offset 0, more remain, and the next portion begins at offset 20.